For a screenplay feedback service, the developer needs two things back from each submitted PDF script: Claude's notes to show the writer, and a count of how many tokens the script consumed. The current workaround guesses consumption from the page count.

No guess is needed, because the Messages API response to a PDF request carries both. Claude's analysis comes back as text blocks in `content`, and token consumption is reported in `usage` as `input_tokens` and `output_tokens`. A shortened example response from `claude-opus-5-6`:

```json
{
  "content": [{"type": "text", "text": "The key findings include..."}],
  "stop_reason": "end_turn",
  "usage": {"input_tokens": 45000, "output_tokens": 300}
}
```

The service displays the `text` value of each text block as the notes and stores the two `usage` numbers with the submission. The figures above belong to one example request.